Quoting a household move can require a truck's availability, a crew's schedule and a distance estimate, sometimes several at once. A moving company's developer has those functions ready and needs a structure for connecting them to the Claude API.

The canonical structure for client-executed tools is a `while` loop keyed on `stop_reason`:

1. Send a request with the `tools` array and the user message.
2. When Claude wants tools, the response has `stop_reason: "tool_use"` and one or more `tool_use` blocks.
3. Run the tool for every block, and format the outputs as `tool_result` blocks.
4. Send a new request containing the original messages, the assistant's response and a user message with the `tool_result` blocks.
5. Repeat while `stop_reason == "tool_use"`.

If a response asks for both truck availability and crew schedule, both functions run before the next request goes out.